**Hard pass/fail cutoffs and tradeoff criteria**

A hard pass/fail cutoff turns a measurement into a binary grade: an output is either inside the limit or outside it. In an eval for a Claude-powered app, this is the weaker choice when a criterion really expresses a tradeoff, such as "shorter is better, but not at the cost of completeness". The binary grade throws away the shape of that tradeoff. A continuous measure that the eval reports is preferable, since a threshold can always be applied to it later.